**Does the tool runner's compaction helper work with Mythos 5.2 on Bedrock? If not, I'll fall back to on-demand compaction.**

Neither is something to count on. For Amazon Bedrock, Anthropic's docs list neither Claude Mythos 5.2 nor Claude Fable 5.2 for the tool runner compaction helper, nor for on-demand, background or keep-tail compaction. Your fallback has the same gap as your first choice.

Compaction does appear as a beta feature on Bedrock in general, but these two models are served only on the `bedrock-runtime` endpoint, so the platform-wide status doesn't settle the matter for them. If your design needs one of those four forms, use the first-party Claude API surface or a different approach.